Before a public librarian adds anything to the handout she keeps for veterans and their relatives, she checks who stands behind it. A patron has told her about a Claude add-on that finds family programs, and her first question is which organization had a hand in making it.

The add-on is Military and Veteran Family Assistant, a connector in the Claude marketplace that gives Claude a reviewed list of programs for military and veteran families. It was built in partnership with Blue Star Families, whose website is https://bluestarfam.org/. The librarian can visit that address to learn about the partner for herself, then name Blue Star Families on the handout as the organization the connector was built with. She can also note that the connector is currently in pilot and is not the VA or the military.